Moni, the AI assistant of Korean home shopping operator Lotte Homeshopping, uses Claude for four tasks listed in Anthropic's case study. It automatically analyzes and interprets guidance documents and test reports. It delivers consistent quality assurance (QA) guidelines and responses across all partner interactions. It handles routine inquiries that previously required human specialists. Finally, it provides 24/7 support, which the case study says eliminates delays in partner communications.